**Every reply from the transparency log has `Vary: x-api-key` on it. Does that mean a shared cache is fine as long as it keys on that header?**

No. The Access Transparency transparency log (beta, served by the Compliance API under `/v1/compliance/transparency_log/`) is Anthropic's signed, append-only record of your organization's Access Transparency events, and its responses may be cached only by the client that requested them. Alongside `Vary: x-api-key`, each response has `private` in its `Cache-Control` header, with no exception for any endpoint. Keep shared caches away from these paths entirely, however they build their cache keys. If you want to avoid repeat downloads, do the storing inside the verifier that sends the requests, and follow the `Cache-Control` value on each response.